**Workload Identity Federation and CLI sign-in**

Workload Identity Federation is the Claude Platform authentication method for code that runs in CI or on a server that has an identity provider. Its counterpart for local work is CLI sign-in: on their own machine, a developer signs in with `ant`, Anthropic's command-line tool. The deciding factor between the two is the place where the code executes. A third credential, the Developer API key, covers situations in which neither method works.